**Q: Who gives the overview in the Anthropic and Tenex Cyber 101 workshop, and what does it cover?**

JJ Englert from Tenex, Anthropic's partner for "Claude for Security Leaders: Cyber 101 Virtual Workshop with Tenex", presents the part titled "Where the frontier is." It is a walk through what changed in security during the year, built around three points:

1. Why an exploit that used to take weeks can now take an hour.
2. Why defense has to be a loop and not a queue.
3. Where a security team's judgment still matters most.

The 90-minute session starts with the big picture and then moves to a live demo of Claude Security and the hands-on work.